At the logistics company where Tunde works, the organization requires Bash sandboxing, the Claude Code feature that limits where Claude's shell commands can write and which hosts they can reach. Tunde saved a fix for a blocked command in his project's `.claude` settings file, yet the command fails exactly as before.

The likely problem is the location of the fix. When an organization requires Bash sandboxing, Claude Code can ignore changes saved in a project's `.claude` settings files. Tunde should save his sandbox fixes in `~/.claude/settings.json` instead.

One case remains outside his reach. Managed settings, which an admin edits, can lock a setting. If the setting he needs is locked, an admin has to change it.